**New to this. What do I add to my Cargo project to use Claude, and does my toolchain version matter?**

Two crates get you started with the Anthropic Rust SDK, the beta library for calling the Claude API from Rust. One is the SDK itself, named `anthropic`. The other is Tokio, the async runtime, with its `macros` and `rt-multi-thread` features turned on:

```bash
cargo add anthropic
cargo add tokio --features macros,rt-multi-thread
```

Your toolchain does matter. The minimum supported version is Rust 1.94.1, so update first if yours is older. Anthropic writes its Rust code samples for the latest stable Rust release.